**Stable-first ordering for Claude API prompt caching**

Stable-first ordering lets requests with different per-request context share one prompt cache on the Claude API. The fixed content goes first and carries the `cache_control` breakpoint, and the variable content follows as an uncached suffix. In this Python SDK example, `MANUAL` is a fixed policy manual and `intake_packet(cid)` returns text specific to one claim:

```python
system=[
    {"type": "text", "text": MANUAL, "cache_control": {"type": "ephemeral"}},
    {"type": "text", "text": intake_packet(cid)},
]
```

Reversing the order makes the bytes diverge from the start of the system block, and each request then pays for a new cache write.